The smallest state that renders as a hillclimb eval report on Claude Platform answers three questions: what is each example graded on, which variants were run, and which rows make up the eval set? In `state.json`, the file an adapter hands to the report renderer, the answers go in the arrays `metrics`, `variants` and `examples`. The baseline has to come first among the variants, and no row of the eval set is left out of the examples. Provenance (`source`), runtime fields (`perf_fields`), a rubric (`metrics_md`) and `summary` may be omitted.